# Briefing for administrators: policy and isolation controls in Claude Code 2.1.83

Claude Code is Anthropic's agentic coding tool that runs in the terminal. Version 2.1.83 added several controls that matter to people who manage it for an organization.

**Policy in fragments.** Organization policy lives in `managed-settings.json`. Version 2.1.83 added a drop-in directory, `managed-settings.d/`, alongside that file. Separate teams can each deploy an independent policy fragment there, and the fragments merge alphabetically.

**Deep links.** Links that begin with `claude-cli://` depend on a registered protocol handler. The `disableDeepLinkRegistration` setting, added in the same release, prevents that handler from being registered.

**Sandbox failures.** A sandbox can be enabled and still be unable to start. With the `sandbox.failIfUnavailable` setting, Claude Code exits with an error in that situation instead of running unsandboxed.

**Credentials in child processes.** The Bash tool, hooks and MCP stdio servers run as subprocesses with their own environments. An environment variable strips Anthropic and cloud provider credentials from all three:

```bash
CLAUDE_CODE_SUBPROCESS_ENV_SCRUB=1
```

**Outbound web traffic.** The `WebFetch` tool was changed to identify itself as `Claude-User`. Site operators can use that name to recognize Claude Code traffic and allowlist it through `robots.txt`.

The drop-in directory, the two settings and the environment variable were all additions in 2.1.83, while the `Claude-User` identifier was an improvement to an existing tool.